**Q: Must I buffer outgoing events on my side while a Claude Managed Agents (beta) agent is busy?**

Usually not. The platform queues user events server-side and processes them in order, so `client.beta.sessions.events.send()` can be called without waiting for a response or for a particular session status.

Two states are exceptions. One is a session waiting on your client (`stop_reason: requires_action`), and the other is a session paused at its budget (`budget_reached`). Both accept only settle events, the ones that resolve existing work instead of starting new work: `user.tool_confirmation`, `user.tool_result`, `user.custom_tool_result` and `user.interrupt`. With async tools, a session waiting on you usually accepts a `user.message` as well. Hold new messages only in those states.